**Making the collector reachable from users' devices**

An OpenTelemetry collector that should receive Cowork monitoring events needs to be reachable from the devices that people run Cowork on. The reason is where the events originate: in the default arrangement they leave over each device's own network connection, because the OTel exporter runs on that device. This applies to the Team and Enterprise organizations that can use monitoring, with Claude desktop app 1.1.4173 or later for sessions on a user's computer.